Polling an environment for work on Claude Platform on AWS looks like a read, because the call is `GET /v1/environments/{id}/work/poll`. The HTTP method is misleading here, since the `GetEnvironment` IAM action is not the one mapped to it. Polling shares its permission with `POST /v1/environments/{id}/work/{work_id}` and with the `POST` routes that append `/ack`, `/heartbeat` or `/stop` to that path. A principal that makes any of these calls needs `ProcessEnvironmentWork`.